The Claude Code security policy, SECURITY.md in the anthropics/claude-code GitHub repository, states Anthropic's position on security in one sentence: "The security of our systems and user data is Anthropic's top priority." It goes on to say that Anthropic appreciates the work of security researchers who act in good faith when identifying and reporting potential vulnerabilities. Both statements appear under the heading "Reporting Security Issues".